**Claude Code v2.1.345 and unverifiable git commands**

Claude Code v2.1.345 is the version to update to for one class of command refusals in sessions isolated in a worktree. Before it, the worktree isolation checks also refused a command whenever Claude Code couldn't tell from the command's text where git would run. Such refusals contain one of these strings:

- `verify`
- `verified`
- `computed at runtime`
- `hands text naming git to a shell`

If you see any of them, update Claude Code to v2.1.345 or later.